The `marketing-monday` skill in Anthropic's Small Business plugin sets rules for the competitor scan in its weekly growth briefing. Claude is told to date everything, label observed facts and inferences separately, and "Never present an inference as an observation." Only material changes carry forward into the brief, and a quiet week is reported as such in three lines with no padding. Nothing acts on the intel, because a price move or a campaign is the owner's decision.